**Q: What's the single most common reason the `ant` CLI (Anthropic's command line for the Claude API) authenticates as the wrong identity?**

A leftover environment variable. If `ANTHROPIC_API_KEY` or `ANTHROPIC_AUTH_TOKEN` is still exported in your shell, it outranks the login profiles that `ant auth login` saved, so `ant` sends that stale credential instead. Before `ant` 2.17.0 this holds for every profile. From 2.17.0 there is one exception: a profile passed with the `--profile` flag wins over both variables.

Two signals reveal the problem. `ant` prints a note about the override on stderr, which you will miss if a script discards that stream. You can also ask directly which credential source won:

```sh
ant auth status
```

If the exported variable won, unset it to use the profile.